**I'm about to test a telemetry destination through the Claude API and want to find the test data on my collector's side. What should I look for, and will it keep trying if my collector is briefly down?**

Look for a single span named `anthropic.test`. That is what `POST /v1/organizations/telemetry_destinations/{destination_id}/test` sends, and it goes out with the headers registered on the destination.

It will not keep trying. The Claude API sends the span once, without retries. If your collector does not answer that one attempt with a 2xx status, the response's `result` has the type `failure` and an `error` string with the reason. To try again, make another test request yourself, waiting 10 seconds after the previous one.